A cloud marketplace sells Claude API access to game studios. An admin setting up one studio for added safeguards opens the Claude Console and finds no field for the kind of access the studio has.

For Enterprise Frontier Safeguards (EFS) onboarding on Claude Platform, a customer who buys API access from the platform needs a user profile created through the API. The reason is that the Console can't set the profile's `access_type` field.

The field's spelling depends on the SDK language:

| SDK language | Field name |
| --- | --- |
| Java, PHP | `accessType` |
| C#, Go | `AccessType` |
| Otherwise | `access_type` |

The admin should hand this studio to a developer, who creates the profile with an API request and marks it as eligible for EFS. Both actions can go in one request.